**My desktop automation bot is moving to Claude Haiku 5.5. Someone mentioned a "toolset" for computer use. What is the name, and is it required everywhere?**

The name is `computer_toolset_20260801`. When you migrate Messages API code that uses computer use to Claude Haiku 5.5, this toolset replaces `computer_20250124`. Amazon Bedrock has a second option: `computer_20251124` also works there with Claude Haiku 5.5. That alternative is given for Amazon Bedrock only, so on other platforms move to the toolset. If your bot also rescales point or bounding-box coordinates, update that code to Claude Haiku 5.5's long-edge and visual-token limits in the same change, since other limits can make coordinates wrong without an error.